**Q: Total beginner with JWTs. The token my pod sends to Anthropic is a long string with dots in it. How do I turn that into something readable?**

Put the token in a shell variable named `JWT` and decode it with `jq`:

```bash
jq -rR 'split(".")[1] | gsub("-";"+") | gsub("_";"/") | @base64d | fromjson' <<< "$JWT"
```

The command takes the second dot-separated part, base64-decodes it, and prints the claims as JSON. In Claude's Workload Identity Federation, that token is called the assertion, and you should decode the one you actually sent. Compare its `iss` claim with the issuer's `issuer_url`, and compare `aud`, `sub` and other claims with the federation rule. The Claude Console's authentication history usually makes this manual work unnecessary.